To test a subtitle-timing agent, a developer at a film festival needs the smallest Python call that begins a run on the festival's own server. On self-hosted Claude Managed Agents, a run is a session, and creating one requires two identifiers: the agent's ID, shaped like `agent_011CYm1BLqPXpQRk5khsSXrs`, and an environment's ID, shaped like `env_01595EKxaaTTGwwY3kyXdtbs`.

With his real IDs exported as `AGENT_ID` and `ENVIRONMENT_ID`, and `ANTHROPIC_BASE_URL` and `ANTHROPIC_API_KEY` set for the server, the call through the SDK's `beta` namespace looks like this:

```python
import os

from anthropic import Anthropic

client = Anthropic()

session = client.beta.sessions.create(
    agent=os.environ["AGENT_ID"],
    environment_id=os.environ["ENVIRONMENT_ID"],
    initial_events=[
        {
            "type": "user.message",
            "content": [{"type": "text", "text": "Check the subtitle timings."}],
        },
    ],
)
print(session.id)
```

Note the parameter names: `agent` and `environment_id`. The printed session ID begins with `sesn_`.